Copying last month's setup notes seemed like a shortcut. Noor had already linked her museum's visitor-guide app, built on the Claude API, to one company's hosted tools, and she assumed the notes would cover a second company's as well. The second connection did not work.

Both companies run remote MCP servers, which give remote access to services and tools through the MCP protocol, and both are reached with the Anthropic MCP connector API. The connection instructions, however, are server-specific, and each company that deploys a server provides its own. Notes written for one vendor are no substitute for the other vendor's instructions.

Noor opens the second server's documentation, confirms that she has the authentication credentials it needs, and follows that company's instructions. She also reviews this server's security practices and terms separately, since that review applies to each server before connecting.